Support engineer Kwame has a customer stuck on a billing export and no idea which colleague understands it. He asks his company search, "Who knows about the billing export?"

Questions like "Who works on..." and "Who knows about..." are people queries in Anthropic's Enterprise Search plugin. The source-management skill gives Claude this priority order, with `~~` marking placeholders for connected tools:

```
1. ~~chat (message authors, channel members)
2. Task tracker (task assignees)
3. ~~cloud storage (doc authors, collaborators)
4. ~~CRM (account owners, contacts)
5. ~~email (email participants)
```

Each source identifies people in its own way. Chat ranks first through message authors and channel members, and the task tracker follows through assignees. The ranking weights results without skipping sources, so an account owner recorded in the CRM can still come up for Kwame.